OIDC (OpenID Connect) sign-in to a cloud provider needs a specific permission in the GitHub workflow. This matters for Claude Code Action because AWS Bedrock, GCP Vertex AI and Microsoft Foundry use OIDC exclusively, so a workflow for any of them has to declare it. The permission is `id-token`, set to `write`, and the action's example workflows place it under `permissions`:

```yaml
permissions:
  id-token: write # Required for OIDC
```